Tasks in Claude Desktop on third-party (3P) have home directories inside Claude's virtual machine (VM), and the app creates a data disk to hold them. That disk and a cached copy of the VM workspace bundle are in `vm_bundles/` under the application-data directory. The Claude Code program is stored in the same directory: the binary, a macOS copy from which Code sessions can start, and a Linux build for the VM are in `claude-code/`, `claude-code-fixed/`, and `claude-code-vm/`.